**Legacy ZDR: the one zero data retention exception for Managed Agents**

Legacy ZDR is the single exception to the zero data retention (ZDR) rule for Claude Managed Agents, and it applies to self-hosted Managed Agents only. Outside that case, the beta product, including memory stores in self-hosted sandboxes, is not eligible for ZDR. Sessions are stateful resources, and a session's transcript persists until you delete it.